Claude Platform on AWS and Claude Models on Google Cloud (Anthropic managed) match the Claude API in their support for Anthropic SDK tracing with OpenTelemetry. On each of them, the Messages API is Available and Managed Agents is Available, both for all models. Similar-sounding offerings differ: Amazon Bedrock, Amazon Bedrock (bedrock-runtime), and Claude Models on Google Cloud (Google managed) list only the Messages API for this feature, in which the SDK emits a span per request.